**What does it take to read activity that belongs to a person's account instead of one organization in the Compliance API? I've just inherited this integration.**

The Compliance API Activity Feed calls these activities that belong to an account, and you can recognize them by an `organization_id` of `null`. Three conditions govern them. The member's email address must be on a domain that your parent organization has verified, or the feed does not record the activity. The request must use a key for the parent organization, since no other key returns these activities. And your organization needs a parent organization in the first place: one with no parent never receives them. When any of these is missing, expect those entries to be absent from your results.